**How do I estimate tokens for a request that might fall back? And does `fallbacks` work in batches?**

Token counting doesn't accept the `fallbacks` field. Drop it and count separately with each model's ID, meaning the requested model and each fallback model you care about.

Batch processing doesn't accept the field either, so server-side fallback (the Claude API beta) isn't an option for batched requests.

A third incompatibility shows up in the SDK. Client-side fallback, which runs as middleware on the client, can't be combined with the server-side feature, and the SDK raises an error if you try. Send requests that contain `fallbacks` from a client with no middleware.